A feedback loop between ad-hoc extraction and repeatable pipelines forms when an extractor built for recurring use can also serve one-off requests. One Claude marketplace plugin sets this up automatically: once its Agent Builder skill has built an extraction agent, the Web Expert skill, which does immediate data retrieval, has access to that agent. The plugin that pairs these two skills is Nimble.